`chat`, shown below, is a Claude TypeScript SDK function that uses compaction, the beta that summarizes earlier context server-side on Fable / Mythos 5/5.1/5.2, Opus 4.6+ and Sonnet 4.6+. It records the user's message, calls the beta endpoint, saves the complete content as the assistant turn so that `compaction` blocks survive, and hands back the text of the first text block, or an empty string if there is none.

```typescript
const messages: Anthropic.Beta.BetaMessageParam[] = [];

async function chat(userMessage: string): Promise<string> {
  messages.push({ role: "user", content: userMessage });
  const response = await client.beta.messages.create({
    betas: ["compact-2026-01-12"],
    model: "claude-opus-5-6",
    max_tokens: 16000,
    messages,
    context_management: { edits: [{ type: "compact_20260112" }] },
  });
  messages.push({ role: "assistant", content: response.content });
  const textBlock = response.content.find(
    (b): b is Anthropic.Beta.BetaTextBlock => b.type === "text",
  );
  return textBlock?.text ?? "";
}
```